**Code reviewer here. A colleague says a memory store set to `read_only` is immutable from the agent's point of view in a self-hosted Claude Managed Agents session. True?**

Only half true. With self-hosted sandboxes (beta), Anthropic hosts the memory store and your worker keeps a working copy under `/mnt/memory/` in your sandbox. The `read_only` setting protects the hosted store from uploads. It does not make the local files unchangeable.

The agent can alter that copy with commands it runs through the `bash` tool. Custom tools and MCP servers that you serve from the sandbox can do the same, because they run with the worker's permissions. Tell your colleague that the store is protected from upload, while the files the agent reads on disk remain open to local modification.